**What actually goes over the wire when the Anthropic SDK swaps my identity provider's JWT for a Claude API token?**

With Workload Identity Federation, the SDK sends the JWT to `POST /v1/oauth/token`, using the `jwt-bearer` grant defined in RFC 7523. Anthropic then runs two checks. It verifies the JWT against the issuer's JWKS, the public key set for your registered identity provider. It also tests the JWT against the match conditions of the federation rule, which is the resource that binds that issuer to a service account.

When both checks pass, you get back a short-lived access token of the form `sk-ant-oat01-...`. That token acts on behalf of the service account the rule targets, a named non-human identity in your Anthropic organization. The response format follows RFC 6749 §5.1.